**Why a chart in a Claude document still shows old figures**

When the data in a connected tool has changed but a chart in a Claude document has not, the chart is behaving as designed. An embedded chart or diagram is a snapshot rather than a live feed, so it holds its original values until a person requests a refresh from Claude. This behavior belongs to Claude Docs, the tool for co-written rich-text documents on Claude's paid plans (Team and Enterprise organizations need an admin to have enabled docs).